A portfolio review does not establish who approved a change, so signing is left to the advisor and to any reviewer the firm requires. Claude accordingly adds no name or date to the Approval table and never calls the document approved. Reasoning is handled the same way. Client interest, benefits against costs and alternatives considered (template §3–§5) appear only in the terms the advisor supplied during the conversation, with "— advisor to complete" filling any gap. These rules apply to the rebalance rationale memo in portfolio-rebalance-review, a Claude for Financial Advisors skill.